**A shortcut for one action, less emphasis for another**

Luis builds a step-by-step checklist as a Claude Code mod for a QA team. Testers move forward constantly and skip rarely, yet both actions look identical, so he wants the common one tied to a letter and the rare one toned down.

The mod's `Button` element, which runs `onPress`, has a form for each. Combining `hotkey: 'n'` with `plain: true` draws `n: Next` with no brackets and with the `n` in color. Setting `dimColor: true` keeps the brackets and draws the label in gray.

```javascript
const noop = () => {}

Box({
  flexDirection: 'column',
  children: [
    Button({ key: 'next', label: 'Next', hotkey: 'n', plain: true, onPress: noop }),
    Button({ key: 'skip', label: 'Skip', dimColor: true, onPress: noop }),
  ],
})
```

The `noop` function in this JavaScript stands in for his callbacks.